**The `resume` option with a session store**

`resume`, an option of `query()` in the Claude Agent SDK for TypeScript, takes the ID of an earlier session. Combined with `sessionStore`, which holds the adapter that stores transcripts, it continues that session. The three reference adapters, `S3SessionStore`, `RedisSessionStore` and `PostgresSessionStore`, all support it in the same way. They are examples to copy, not production-maintained packages.

```typescript
for await (const message of query({
  prompt: 'Continue where we left off',
  options: {
    sessionStore: store,
    resume: 'previous-session-id',
  },
})) {
  // ...
}
```